Plenty of headroom on the requested model says nothing about whether a retry can run. Consider a Claude Messages API request to Claude Opus 5.5 that names Claude Opus 5 in `fallbacks`. The retry counts against Claude Opus 5's limits, and if those have no room, the refusal is what comes back. An estimate of expected refusals tells the team how large the backup model's limits need to be. This per-model counting is the rate-limit rule of server-side fallback, a beta feature.